The **Create in AWS** step of the Claude Console's **Connect storage** dialog offers three ways to build Enterprise Frontier Safeguards (beta) customer-owned storage on Amazon S3. With **CloudFormation** or **Terraform**, the stack deploy or apply that makes the bucket and its key makes all the IAM roles too, leaving nothing further to run. **Your own tooling** lists role ARNs, and you create one role per ARN with the exact name that the ARN contains.